Siobhán's gateway passes only beta values that appear on an approved list, and it renumbers tool call identifiers to match its logs. Her developers want to use auto mode in Claude Code, and she asks what her gateway must let through.

Auto mode uses server-side classifier review. Claude Code asks for the review with an `anthropic-beta` value, currently `dangerous-tool-use-2026-09-03`, which pairs with the `safeguards` body field. The review comes back in the response's `safeguard_results` field.

The gateway has to forward the header and the field unchanged. Since Siobhán allows `anthropic-beta` values by name, she adds that value to her list and still forwards `safeguards`. On the return path, responses and streaming events must come back unchanged, including `safeguard_results` and tool-use IDs. Her renumbering step has to go, because it rewrites those IDs.